**How to roll out Claude Code securely across a team**

1. **Enforce standards centrally.** Put organizational standards in managed settings.
2. **Share what has been approved.** Distribute approved permission configurations through version control. Give sensitive repositories their own project-specific permission settings.
3. **Restrict MCP servers.** Model Context Protocol (MCP) servers that are project-scoped are defined in `.mcp.json`, a file you can commit to source control. Don't treat a review of that file as your only control, since it doesn't reveal every server a session can load: plugins can add servers, while claude.ai connectors and servers at other scopes are set up outside the repository. To restrict which servers run in your organization, use managed MCP configuration. You can also configure Claude Code permissions for MCP servers.
4. **Watch for settings changes.** `ConfigChange` hooks let you audit settings changes made during sessions, or block them.
5. **Monitor usage.** Track how Claude Code is used through OpenTelemetry metrics.
6. **Offer stronger isolation where it is wanted.** For additional isolation, the whole Claude Code (local mode) process can run inside the sandbox runtime or inside a dev container.
7. **Train the team.** Teach security best practices, including two habits for work on sensitive code: reviewing all suggested changes before approving them, and regularly auditing permission settings with this command:

```text
/permissions
```